New members of a fitness-coaching app each get a record on Claude's side, followed by a sign-up link. Record creation succeeds, but the call that generates the link is denied for the same backend role.

The records are user profiles on Claude Platform on AWS, where AWS IAM gives each route its own action in the `aws-external-anthropic` namespace:

```text
POST   /v1/user_profiles                      CreateUserProfile
GET    /v1/user_profiles                      ListUserProfiles
GET    /v1/user_profiles/{id}                 GetUserProfile
POST   /v1/user_profiles/{id}                 UpdateUserProfile
DELETE /v1/user_profiles/{id}                 DeleteUserProfile
POST   /v1/user_profiles/{id}/enrollment_url  CreateUserProfileEnrollmentUrl
```

`CreateUserProfile` covers only the first route. The link comes from the `enrollment_url` route, so the role also needs `CreateUserProfileEnrollmentUrl`. A `POST` to an existing profile's ID is an update and needs `UpdateUserProfile`. All six actions reach CloudTrail as Data events, the class for high-volume data-plane operations.